**Q: Quick one: how do I tell a Claude Managed Agents session which folder a GitHub repo should show up in? Using the Java SDK.**

Set `mountPath` on the repository resource. The builder for that resource takes the repository address, the mount location and the GitHub token together:

```java
import com.anthropic.models.beta.sessions.BetaManagedAgentsGitHubRepositoryResourceParams;

var repo = BetaManagedAgentsGitHubRepositoryResourceParams.builder()
    .url("https://github.com/org/repo")
    .mountPath("/workspace/repo")
    .authorizationToken("ghp_your_github_token")
    .build();
```

With these values, `https://github.com/org/repo` is mounted at `/workspace/repo`. Pass `repo` to `.addResource(...)` on `SessionCreateParams.builder()` when you create the session through `client.beta().sessions().create(...)`. As the `Beta` prefix and the `beta` package indicate, the class belongs to the beta part of the Anthropic Java SDK.